**What users can change about `managedMcpServers` servers in Claude Code**

`managedMcpServers` servers, the remote MCP servers an administrator provides in Claude Code v2.1.259 or later, cannot be edited or removed by users. Running `claude mcp remove` on one reports that the organization provides it. If `managed-mcp.json` is not also deployed, a user can add an entry under the same name, and it is saved but goes unused while the provided server is present. Users do keep one control: `/mcp` lists provided servers under **Managed MCPs**, where each user can turn one off for themselves.